Muting one Datadog host through the API means sending a body with an `end` time and a `message` to that host's mute path. The `end` value is expressed in Unix seconds. According to the Datadog API reference in the `datadog-api` skill (datadog plugin, Anthropic's claude-tag-plugins repository), the path is `/api/v1/host/{name}/mute`, and the mute is lifted through `/api/v1/host/{name}/unmute`. Both use the `POST` method.

```
POST /api/v1/host/{name}/mute     body: {"end":<unix_s>,"message":"..."}
POST /api/v1/host/{name}/unmute
```